**Q: If my request to create a Datadog monitor times out and I send it again, I could end up with two monitors. Have I got that right?**

You have. According to the Datadog API reference in the `datadog-api` skill of Anthropic's claude-tag-plugins repository, none of the Datadog write endpoints are idempotent. An idempotent call has the same effect whether it is sent once or several times, and these calls do not have that property. The reference gives two examples: creating a monitor twice creates two monitors, and posting an event twice creates two events.

Its advice is to check for existence first if a retry is possible. In your case, that means looking for the monitor before sending the create request again.